**Q: Repos on Azure DevOps and AWS CodeCommit, cloned over SSH in Cowork tasks. Anything to change?**

Yes. Use the repositories' `https://` URLs in Cowork tasks instead of SSH remotes. This applies to both Azure DevOps and AWS CodeCommit.

The reason is an encryption change that starts on January 4, 2027. From that date, the shell commands Claude runs in a Cowork task's virtual machine might not connect to servers that support only finite field Diffie-Hellman key exchange or DSA keys. Your Cowork network settings still decide which hosts those commands can reach, so the repository's host also has to be allowed, for example under **Add a website** on individual plans that offer it or **Additional allowed domains** on Team and Enterprise plans.